Suppose a Claude Enterprise admin needs to adjust a group's permissions, or work on connectors, governance, spend, visibility, or roles. All of these controls live in one of the three places from which Claude Enterprise is administered, and that place is Organization settings. It carries the majority of the controls an admin uses, and its job with respect to groups is to define what each group may do. The other two places are the identity provider and Claude Console.